`test-fixtures/corpus/threads/INC-2033.md` is a test-fixture file in the anthropics/oncall-kit GitHub repository, the reference kit for putting Claude in a team's incident channel. Its title marks it "FICTIONAL — test fixture" and dates the incident 2026-07-01. The file reads as a chat thread: alerts-bot reports `mq-depth` firing at 15:45, and a responder named Dan Kovac guesses that upstream CI is slow, rules that out, inspects the coordinator logs, names a retry storm as the root cause, pauses retries, and resolves the incident at +31m.